`enrich_digest` is the part of the scheduled merchant digest in Anthropic's commerce-agents repository through which digest items carry records. When an item's `ref_id` is one that a tool returned during the agent's turn, the item carries the corresponding listing or change record. On delivery, the scheduled-digest README advises sending the `digest` field from a `run_morning_digest.py` run to systems and sending the text to people.